# Self-test: the web search cap in the Claude Messages API

The web search tool's `max_uses` parameter limits how many searches Claude runs in one turn. Answer each item before reading its solution.

**1. With `max_uses` at 3, two direct searches fail and one succeeds. How many remain?**
None remain. A failed search consumes the allowance just as a successful one does.

**2. Claude then makes a fourth direct call. What does the response contain?**
The `web_search_tool_result` is an error with the code `max_uses_exceeded`.

**3. Does the outcome differ if the extra call comes from code execution?**
Yes. Under dynamic filtering, where Claude runs searches from code that filters the results (`web_search_20260209` and later, on Claude 4.6 and later models and Claude Mythos Preview), going over the limit ends the code execution run with an error.

**4. A request makes four direct searches, and you send a follow-up whose last message holds only `tool_result` blocks. `max_uses` is 6. How many searches are left?**
Two are left. Such a request continues the same turn, as does one that resumes after `pause_turn`, and the earlier searches count. Had Claude run those four from code execution through dynamic filtering, they would not count.

**5. Can a turn ever make more than `max_uses` calls?**
It can with Resumable Messages, which are in beta. When you resume a turn with a resumption token, the cap applies to each request and not to the whole turn.

**6. Is a cap of 3 reasonable for "Who won last night's match?" and for "Compare these eight vendors"?**
It fits the first prompt, since single-fact queries typically use 1–3 searches. The second is comparative, multientity research, which can use 10 or more.